**High input token bills from Claude Code after adding a gateway**

*Q: Since we moved Claude Code behind a gateway, `input_tokens` is huge every turn. Nothing errors. Where should I look?*

Check whether prompt caching survives the gateway. It has no beta pairing, and breaking it raises no error; each turn is billed as uncached input, and `usage` shows high `input_tokens` with little or no cache activity. Claude Code marks content for caching by adding `cache_control` to `system` blocks and to entries in `messages`, which includes `role: "system"` entries appended during the conversation. Pass `cache_control` through untouched in every position, and keep block-form `system` and message content as blocks, because flattening them to plain strings breaks caching.